An engineer building an internal analytics dashboard for a publishing house needs a database table for Claude events and wants to know which columns every row can share. The Compliance API Activity Feed (`GET /v1/compliance/activities`) returns a `data` array, and each entry is an Activity object with the same top-level shape.

Six fields are common to all entries. `id` is a string that uniquely identifies the activity, and `created_at` is an RFC 3339 string giving when it occurred. `organization_id` and `organization_uuid` identify the organization and can be null. `actor` describes who or what performed the activity. `type` is a string naming the kind of activity, such as `claude_chat_created`.

Other fields depend on the type: chat events carry `claude_chat_id`, and file events carry `claude_file_id`. The engineer can give the six shared fields their own columns and keep the type-specific fields in a flexible one.